Staff at a home-repair marketplace sometimes ask the help desk why Claude refused a prompt. The developer answers by matching timestamps between her screening server's database and users' screenshots, which is slow and often ambiguous.

The organization's Activity Feed gives her a better key. Inference hooks, the Claude Enterprise feature that holds requests for an AI security server's allow or deny verdict, record four kinds of activity there: configuration changes, denials, circuit breaker trips (enforcement stopping after sustained server failures), and requests that proceeded without inspection because no verdict could be obtained. Denial records carry identifiers that let her join each denial to the matching record in her own system, replacing the timestamp guesswork.

There are limits. The uninspected-request records appear only while **Enforce verdicts** is on and **Mode** is **Allow the request**, and no per-request activities are recorded while the breaker is tripped.